Referees occasionally correct a score after a match, and an amateur-league assistant forwards the correction as one more answer to Claude's original lookup. Depending on the conversation, the developer sees three different rejections.

All three come from one Messages API rule: a tool call accepts no more results after its final result. Which 400 error appears depends on the history:

- No Claude response lies between the two results: `each tool_use must have a single result`.
- The call had a running result (`status: "running"`, from async tools), then a final one, then the extra: `was sent after the call ended`.
- The call's first result was already final, so it was never async: ``unexpected `tool_use_id` found in `tool_result` blocks``.

In every case the extra result has to be dropped. Claude doesn't receive the dropped correction, but a later tool call, such as a fresh score lookup, can return it.